**My chat UI has a Stop button. Once a Claude stream has started in the TypeScript SDK, am I stuck reading it to the end?**

No, the Anthropic TypeScript SDK gives you two ways to cancel. Inside the `for await` loop, a `break` cancels the stream. The other route is calling `stream.controller.abort()` on the stream object.

```typescript
const client = new Anthropic();

const stream = await client.messages.create({
  max_tokens: 1024,
  messages: [{ role: "user", content: "Hello, Claude" }],
  model: "claude-opus-5-6",
  stream: true
});
for await (const messageStreamEvent of stream) {
  console.log(messageStreamEvent.type);
  break; // cancels after the first event
}
```

Using `break` fits when the loop itself decides to quit. A Stop button's handler lives outside the loop, so have it call `stream.controller.abort()` instead.